`write` and `edit` both act on files in Claude Managed Agents, but in different ways. `write` writes a file to the local filesystem, whereas `edit` performs string replacement in a file. A third tool, `bash`, executes bash commands in a shell session. All three are built-in members of the prebuilt toolset `agent_toolset_20260401`, alongside `read`, `glob`, `grep`, `web_fetch` and `web_search`.